**Getting quoted passages from Claude without spending output tokens on them**

Quoted passages can arrive in a Claude API response without adding to the output token count. With the citations feature on a supported model such as `claude-opus-5-6`, the model emits its references in a standardized internal format, and parsing turns those into location indices plus the passage itself. That makes the feature very efficient with output tokens. The passage appears in `cited_text`, a convenience field excluded from output tokens. Sending it back in a subsequent turn of the conversation leaves it excluded from input tokens as well.